**Q: We shipped a bad update to one of our company's Claude plugins. Can I put the old version back through the API?**

Yes, provided the Plugin is organization-owned and you are a Claude Enterprise organization. The Plugins API has an Update Plugin endpoint, `POST /v1/organizations/plugins/{plugin_id}`, which changes which stored version is served to members. Send the ID of the earlier version as `served_version_id` and members are served that one. No new version is created by the call; it only selects among versions already stored.

Consider one side effect before you send it. The request pins the served version, so later uploads through the Plugins API are stored without being served. Pinning cannot currently be undone, either through the API or in claude.ai.